Running Kubernetes on a managed provider other than AWS, Google Cloud or Azure does not rule out federating with the Claude API. Kubernetes itself gives pods projected service account tokens and makes the API server their OIDC issuer, so all distributions share the same mechanism. On such a provider, or on any other distribution, take whatever issuer URL the cluster reports and apply the general Kubernetes setup for Workload Identity Federation (WIF). EKS, GKE and AKS differ in that their issuer URL is managed by the cloud provider.